`organization_id` is an optional query parameter on Get Plugin Marketplace (`GET /v1/organizations/plugin_marketplaces/{marketplace_id}`), a Plugins API endpoint of the Claude API for Claude Enterprise organizations. It redirects the read from the organization where the key was created to a child organization of the key's parent. That ability belongs to keys with the `read:org_audit` or `read:compliance_org_data` scope that were created for all of a parent organization's linked organizations. The child is identified by its UUID or by its `org_`-prefixed ID.